**Is skills-over-MCP a real standard yet, or just somebody's side project?**

It is an official Model Context Protocol (MCP) extension. The Skills extension has the identifier `io.modelcontextprotocol/skills`, and its specification is published in the `modelcontextprotocol/ext-skills` repository on GitHub. The Skills Over MCP Working Group maintains it, and its proposal, SEP-2640, is Final.

A final specification does not mean that every tool supports it today. SDK and host support is still being implemented, so confirm that your SDK and your host application handle the extension before you depend on it. The MCP client support matrix and the implementations list in the ext-skills repository show current coverage.